To give an owner the full view of their stock, a buy list is shown in HTML alongside the chat summary, which stays in place. Items appear in a table ordered by stockout date, set in mono tabular-nums numerals, with status pills marking urgency as order now, order soon, fine or past the point of no return. A reorder panel lists quantities and dollar totals, and a separate part covers slow movers and the cash tied up in them. This artifact is produced by inventory-planner, a skill in Anthropic's small-business plugin, using the house style in `../../shared/artifact-style.md`.